# Worked Example: Joining a Zoom Video SDK for Web Session with a Custom Background

A developer wants a browser app that joins a session in WebRTC mode, starts camera and microphone, and shows an image behind the user. The code uses the calls documented by the partner-built Zoom plugin for Claude in anthropics/knowledge-work-plugins.

```javascript
import ZoomVideo from '@zoom/videosdk';

const client = ZoomVideo.createClient();
await client.init('en-US', 'Global', {
  patchJsMedia: true,
  webrtc: true
});
await client.join(topic, signature, userName, password);

const stream = client.getMediaStream();
await stream.startVideo();
await stream.startAudio();

if (stream.isSupportVirtualBackground()) {
  await stream.updateVirtualBackgroundImage('https://example.com/bg.jpg');
} else {
  console.log('Virtual backgrounds not supported on this device');
}
```

**The order of calls.** The first lines follow the SDK's strict five-step lifecycle: create, initialize, join, get the stream, start media. Departing from that order leads to silent failures.

**The `webrtc: true` option.** This flag turns on WebRTC mode. The plugin's reference credits it with direct peer-to-peer streaming, video up to 1080p HD, and improved performance for direct streaming.

**The position of `getMediaStream()`.** Had the developer placed this call above `client.join(...)`, it would have returned `undefined`. The plugin's reference names this as a common mistake: the method works only after joining.

**The background.** Support is tested first, since some devices cannot show virtual backgrounds. The URL argument sets a custom image. To blur instead, the developer would call `stream.updateVirtualBackgroundImage('blur')`, and to clear the background later, `stream.updateVirtualBackgroundImage(undefined)`.